**Collecting results from all pages in an asyncio program**

Results from Claude API list methods arrive in pages, but an async Python program can gather them in one loop and let further pages be requested along the way:

```python
import asyncio
from anthropic import AsyncAnthropic

client = AsyncAnthropic()


async def main() -> None:
    all_batches = []
    async for batch in client.messages.batches.list(limit=20):
        all_batches.append(batch)
    print(all_batches)


asyncio.run(main())
```

Synchronous code writes `for batch in client.messages.batches.list(limit=20):` on an `Anthropic` client. The Anthropic Python SDK calls this feature auto-pagination.